**Q: As counsel, I'd expect the AI policy sweep report to be as sensitive as the assessments behind it, so I shouldn't forward it freely. Is that how the plugin sees it?**

Yes. The sweep report template in the `policy-monitor` skill of the ai-governance-legal plugin (anthropics/claude-for-legal) carries a notice near the top. It says the sweep is derived from AI Impact Assessments, triage results and vendor AI reviews that bear the plugin's privilege/confidentiality marking, and that the sweep inherits that status. The notice then warns: "Distribute deliberately — forwarding gap findings outside the privilege circle can waive privilege on the underlying assessments." The risk it names therefore extends to the documents the report was built from.